A team lead at a small software company has a project that was built before anyone on the team thought much about AI. She wants a structured review of it, measured against an established set of ideas about building with AI at the center, and she wants help reworking it afterward.

AI-Firstify is a plugin aimed at that job. It is listed in the Claude plugin marketplace on claude.com, where its listing describes it as an "AI-first project auditor and re-engineer." The two roles match her two needs: auditing examines the project, and re-engineering reworks it. According to the listing, the plugin is based on the 9 design principles and 7 design patterns from the TechWolf AI-First Bootcamp.

She can find it at https://claude.com/marketplace/plugins/ai-firstify, a page that offers an install option and a link to view the plugin's code.